Fetching the resource is the usual next step after a Claude Managed Agents (beta) webhook, but a removed memory store leaves nothing to fetch, so the event itself is final. One notification covers the store along with its memories and memory versions, which get no events of their own. It is sent even if the store had been archived beforehand, whereas a repeated archive of such a store sends nothing. The event type to handle this way is `memory_store.deleted`.